**From catalog to session in Claude Code**

Getting several plugins from the same catalog into Claude Code does not mean registering the catalog repeatedly. The catalog, called a plugin marketplace, is added a single time. Each plugin it lists is one directory holding skills, agents, hooks, MCP servers, or other components, and that directory is installed whole. Claude Code then loads what is inside. To choose which plugin to install, you give its name, for example:

```
commit-commands@claude-plugins-official
```